"Try again" is the control to use when a Claude phone verification code has not arrived. Clicking it resets the modal (the verification dialog) so the phone number can be reentered, and the user should make sure the number is correct. The text may take a few minutes to arrive, so "Try again" is meant for when more than five minutes have passed.